Credit scores are the subject of three tool names available when Claude is connected to a user's OnePay accounts. One name refers to the score itself, one to its factors, and one to its history:

```
get_credit_score
get_credit_score_factors
get_credit_score_history
```

The trio belongs to OnePay, an integration listed in the Claude marketplace for getting answers about OnePay accounts from Claude.